A team running a clinic appointment scheduler has a growing list of tickets against its Python client for Claude Managed Agents (beta): lost connections, redeploys in the middle of a turn, booking functions that raise exceptions, and results that never reach the session. Each engineer has proposed a separate patch to the single streaming loop that answers custom tool calls, the calls that the client executes itself.

One existing design already covers that list. Anthropic's reference custom tool loop for the Python SDK handles all five gaps of the simple loop: dropped streams, restarts, tool errors, failed sends, and interrupts that close a call before its tool has started.

It is asynchronous and begins from `AsyncAnthropic(max_retries=10).beta.sessions`. The team supplies `async` versions of its tool runner and its approval prompt, and runs the loop on Python 3.11 or later with `anthropic` 2.19.0 or later.